**Can a user's gateway token do more than the Claude Office add-in does?**

*I assumed the token we hand to Claude for M365 users is limited to whatever the add-in calls. A colleague disagrees.*

Your colleague is right. The add-in calls only the endpoints listed for its gateway API format (`anthropic`, `bedrock`, or `vertex`), but that describes the add-in's behavior and doesn't restrict the token. If your LLM gateway also forwards other paths, such as the Anthropic API's file and batch endpoints, a user's gateway token can call them with the gateway's provider credential.

Two measures limit what the token can reach. Give the gateway a provider credential from a workspace, account, or project that you use only for this gateway, and expose only your format's listed endpoints to users' tokens.